**System messages placed in the middle of a conversation**

System messages sent mid-conversation, rather than written into the system prompt, left the prompt cache intact in Anthropic's October 20, 2026 test. With about 101,000 tokens in the 5-minute cache, a 25-token system message read all of them and wrote only its own text. A 25-token status line closing the newest user turn gave that result too. Placing those 25 tokens in the system prompt rewrote everything. The requests used the Messages API with automatic caching and no tools, on Claude Fable 5.1, Claude Opus 5.5, Claude Sonnet 5.5, and Claude Haiku 5.5.